**The async call reference**

The async call reference is a short label that the Claude API gives each async tool call, meaning a call that the application answers with `status: "running"` and completes in a later `tool_result` block. It is part of the text that the API adds to results. Claude is the only party that uses it. The reference is separate from the call's `id`, and the application has no reason to send it in a request or parse it from a response.